Campers reach a campsite finder's connector in two ways. Some browse for it in Claude's Connectors Directory, and others accept it when Claude suggests it in a chat. The developer has started a branch that tries to detect the entry point and route each kind of visitor separately.

The branch can be deleted. In sign-up from a connector, both entry points show a dialog box that offers **Continue with Claude**, and Claude's request to the developer's authorization server is the same from every place that displays that dialog box. One implementation covers them all. What varies is the person's choice: **Continue with Claude** adds `idp_hint=claude` to the request, and **Use a different login** leaves it out.

This flow is part of signing in with Claude, a Beta Service whose endpoints, parameters and behavior can change.